**Q: Weekly check-ins with Claude Cowork pilot teams sound like a lot of hovering to me. What are they for, and how else do we win over skeptical colleagues?**

Anthropic's guide "Deploying Claude across your organization" says the weekly check-ins are not for micromanaging. Pilot teams surface edge cases fast, and the check-ins let you hear about those cases while they are fresh and act on them before a broader rollout. For winning people over, the guide encourages champions, the early adopters leading the pilot, to show the impact of Claude Cowork live with their teams. Its example is a legal team that watches a four-hour contract review happen in forty-five minutes on a real contract they recognize. The guide says those colleagues will become champions too.